**Where can I check which scopes I was actually granted after logging in through the MCP Inspector?**

Open Connection Info. Once an OAuth flow has completed, that view in the MCP Inspector lists the granted scopes, meaning the permissions the authorization server approved. It shows two other things alongside them: the authorization status, and the dynamically registered client, that is, the client the Inspector registered with the authorization server through dynamic client registration. If you want to confirm that the sign-in to a remote MCP server succeeded, or compare what was granted against what you expected, Connection Info is the place to look.